**Headers and query strings in a self-hosted Agent Proxy check**

The check that Claude Code's self-hosted Agent Proxy sends to Anthropic before forwarding a session's request carries, by default, the whole query string. It also carries each header the proxy doesn't remove, value included, which covers cookies and API keys placed in any header other than `Authorization`. Two kinds of header appear by name only: the session's `Authorization` header and the headers you configure the proxy to strip.